Some local tools work only while the Claude desktop app is open on the user's machine, so a Claude Enterprise user who relies on one should leave the app running. Apart from that condition, existing plugins, skills and connectors come along when chat and Cowork become a single experience, which is named unified Claude.